**How doc-coauthoring closes its drafting stage**

Anthropic's doc-coauthoring skill, a three-stage workflow for writing documents with Claude, ends its Refinement & Structure stage with one more review. Once all sections are drafted and refined, Claude announces this and reviews the complete document for overall coherence, flow and completeness, then provides any final suggestions. It finishes by asking the user whether they are ready to move to Reader Testing, the stage where a fresh Claude instance tests the document, or whether they want to refine anything else.